**If I send old thinking blocks to Claude Haiku 4.5 and it ignores them, am I still charged?**

Not for the ones it strips. By default, Claude Haiku 4.5 keeps only the thinking of the turn in progress and removes earlier thinking blocks once you send a user message that isn't a tool result. On any Claude model that strips them this way, thinking from earlier turns isn't billed, takes no room in the context window and doesn't count toward `max_tokens`.

Watch the boundary, though. Thinking from earlier requests within the turn still in progress hasn't been stripped, so the Claude API bills it as input and it does use the context window.